**Q: Our team spends ages on quarterly letters and decks for the partners. A colleague told me the Hanover Park plugin for Claude is pitched at that kind of work. Is she right?**

She is. According to its listing in the Claude marketplace, the Hanover Park plugin makes a user's Hanover Park data easily reachable in Claude, so that the user can run analyses and generate investor reports, quarterly letters, slide decks and more "in minutes." The listing also says that users can surface insights for their partners that "would previously take days to produce by hand." Both time comparisons, the minutes and the days, are claims made by the marketplace listing itself.